Spend on Claude Platform on AWS jumped this afternoon, and someone needs to see what makes it up. The AWS bill offers one line item in Claude Consumption Units (CCUs), and AWS Cost Explorer offers an aggregated CCU figure. The place that breaks costs down in real time is reached by going through the AWS Console, and it is the Claude Console.